**Q: My understanding is that I can make up the room name in Zoom Video SDK myself, and two people with the same name land in the same call. Is that right?**

Yes. The name goes in the `tpc` claim of the JWT (JSON Web Token) that authenticates each user, and it stands for the topic or session name. The Video SDK authorization reference in the partner-built Zoom plugin for Claude says it can be any string you choose, and gives `"room-123"`, `"consultation-abc"` and `"game-lobby-5"` as examples. All users who join with the same `tpc` value join the same session, so two tokens that both carry `"room-123"` put their holders together.